Claude Tag API errors use the standard Claude API error shape, with one field worth checking: `error.details.error_code`. When an HTTP status can have more than one cause, the response can include this code to say which one applies. It isn't always present, and a response without it is handled according to its status. Developers who reach this beta API (limited to Claude Enterprise organizations) through the SDK or the `ant` CLI should begin troubleshooting by installing the latest version.